Registration has to come first when a Windows app wants session callbacks such as `onSessionJoin` from the Zoom Video SDK. The delegate that handles those callbacks needs to be attached before the app calls `joinSession()`. The Zoom plugin for Claude lists this under the checklist question "Is the delegate registered?", and the call that does the registering is `sdk->addListener(delegate)`.

```cpp
sdk->addListener(new MyDelegate());
sdk->joinSession(context);
```